**`cma-server` in `docker-compose.yml`: default memory**

`cma-server` is the server's service in the Docker Compose stack of self-hosted Claude Managed Agents. By default its container runs without a memory limit, and in that state the event read limit is 512 MiB. That limit is the most bytes of one thread's events the server reads into memory. The first step toward a higher one is editing `docker-compose.yml` so that the service has a memory limit of at least 6 GiB.